**Allowing some shell commands and refusing others**

A site reliability engineer, Kofi, has built a helper in Claude Code for inspecting servers. It needs the shell to look around, yet a few commands should never run. Taking the shell away makes the helper useless, so Kofi has been watching each command by eye.

What fits is a `PreToolUse` hook on his Claude Code subagent. A hook of this type validates an operation before it executes, which gives more dynamic control over tool usage. It is the right choice when some operations of a tool should be allowed and others blocked.

```yaml
hooks:
  PreToolUse:
    - matcher: "Bash"
      hooks:
        - type: command
          command: "./scripts/validate-command.sh"
```

Placed in the subagent's frontmatter, this runs Kofi's script before each Bash tool call, and exit code 2 blocks the call. For a project-level subagent, he first accepts the workspace trust dialog for the folder containing the agent file.